**Does passing my tool-count check mean the request will go through?**

*Before each call to `claude-opus-5-6` I assert that there are at most 256 strict tools. I figured that rules out any complexity rejection from structured outputs.*

It rules out only the explicit limit. The Claude API also applies internal limits to the size of the compiled schemas, and a request can exceed them while sitting well under 256 tools with `strict: true`. In that case you get a 400 error with this message:

```
Schema is too complex for compilation.
```

The message refers to the combined complexity of the schemas in the request, which together exceed what can be efficiently compiled. Keep your assertion, but handle this 400 too, and respond by reducing schema complexity. Some limits differ on Claude 5.5 and earlier models.